**Image media types for Claude vision**

`image/jpeg`, `image/png`, `image/gif`, and `image/webp` are the four image media types that the Claude Messages API supports. They correspond to JPEG, PNG, GIF, and WebP files. When an image is embedded in a request as base64 data, the value goes in the `media_type` field of the image block's `source` object, so a PNG chart would be sent with `"media_type": "image/png"`.